**Do Claude's requests through the Zoho CRM connector sit outside our API credits? I assumed a connector wouldn't be counted.**

They are counted. The security and access notes in the connector's Claude marketplace listing say: "Calls count toward your Zoho CRM API credits." The listing makes no exception by type of call, so work such as querying modules, running bulk operations on records, or updating workflow rules through Claude draws on your Zoho CRM API credits. Asking in plain language changes how you make the request, but the calls behind it are still counted. Sign-in uses OAuth, and the actions follow your own Zoho CRM role and permissions.